Redesign comes first when a Zoom integration expects RTMS to work from the frontend alone. The reason lies in where media is taken in: ingestion is backend-first, and any frontend is an optional consumer of backend outputs such as a WebSocket or SSE feed. This guidance is step 1, "Confirm Architecture Assumption", of the RTMS 5-Minute Preflight Runbook that ships in the partner-built Zoom plugin for Claude in the anthropics/knowledge-work-plugins repository.